The completeness score in the `/explore-data` skill (data analyst plugin, Anthropic's knowledge-work-plugins repository) rates every column by the share of its values that are non-null. There are four levels:

- Complete, >99% non-null: Green.
- Mostly complete, 95-99%: Yellow, meaning the nulls should be investigated.
- Incomplete, 80-95%: Orange, meaning the analyst should understand why and whether it matters.
- Sparse, <80%: Red, meaning the column may not be usable without imputation.